A board-game café runs a Go bot that explains rules to players. Its maintainer must include a nested field in the JSON body of a Claude request, finds no matching member on `anthropic.MessageNewParams`, and starts thinking about forking the library to add one.

No fork is needed. The Anthropic Go SDK has a request option, `option.WithJSONSet()`, that adds an undocumented field to the request body. Its first argument is a path written in sjson syntax, and its second is the value placed at that path.

```go
message, err := client.Messages.New(ctx, params,
	option.WithJSONSet("some.json.path", map[string]string{"my": "object"}),
)
```

In this call `client` comes from `anthropic.NewClient()`, `ctx` is a context, and `params` holds the usual typed fields. The path and value shown are placeholders for the maintainer's own.